A Homebrew user who would rather avoid Claude Code releases with major regressions, and accepts being typically about a week behind, wants the stable release channel, which the `claude-code` cask tracks. Someone who wants each new version as soon as it ships wants the latest channel, tracked by the `claude-code@latest` cask. In both cases the update has to be run by hand, with `brew upgrade claude-code` or `brew upgrade claude-code@latest` to match the installed cask.